**A config file copied across a model switch**

After a bike-share company pointed its repair-ticket triage service at Claude Sonnet 5.5, the cost and latency charts shifted, even though the configuration was copied line for line from the Claude Sonnet 5 deployment. The copied value to look at is `effort`. Effort is the main control for how much Claude Sonnet 5.5 thinks, and the amount of thinking in turn drives quality, latency, and cost.

The level names carry over, but the levels are recalibrated on Claude Sonnet 5.5. A given level doesn't produce the same amount of thinking that it produced on Claude Sonnet 5, so the earlier tuning is no longer a reliable guide. The fix is a fresh sweep: run the team's own evals, such as a set of past tickets with known correct categories, at each candidate level on Claude Sonnet 5.5, and pick the setting from those new results.